**What it takes to turn a text-only estimate into a firm quote**

Only a drawing can make a text-only line firm in the `rfq-to-quote` skill of Claude for Manufacturing; once one arrives, step 7 runs again as C2, the build from a drawing. An estimator's approval at Gate 3 cannot do it, nor can an override. Entering the features by hand when Fusion is absent (`origin: hand_entered`) changes nothing either. Until then the customer document says "budgetary estimate" and the internal sheet, labelled by the `quote-build` skill, says ROM, short for rough order of magnitude. This is the standing of every Path A line.